**Spending cache breakpoints where the risk is**

Recent history is the part of a computer use conversation most likely to be invalidated in the prompt cache, and it is also where savings add up over a long session. For that reason Anthropic, in "Best practices for computer and browser use with Claude" (May 13, 2026), advises putting as many as three cache breakpoints on the latest tool results. A developer moves them forward every turn and removes the old ones, since the Claude API permits only four. The remaining breakpoint belongs on the system prompt or trailing tool definitions, a prefix that seldom changes mid-session.